**Can the Claude API tell which of our agents a given model call came from, or are calls from our self-hosted Managed Agents server anonymous blobs of conversation?**

The calls carry IDs. When a self-hosted Claude Managed Agents server makes a model call to the Claude API, the call includes three identifiers:

1. the ID of the session
2. the ID of that session's agent
3. the ID of that session's environment

These come on top of the main payload, which is the conversation so far, including tool inputs and tool results. The Claude API is the default inference provider, so a server with no other provider configured sends these IDs with its model calls.